Has a setting been forgotten? A developer at a documentary studio wonders this while launching an archive-cataloging agent on Managed Agents with Claude Sonnet 5.6. The agent will work through thousands of footage descriptions in one session, and the developer can't find a switch for condensing old history.

No switch is needed. Compaction, the summarizing of older conversation so that work can continue, is always on in Managed Agents (beta). It compacts the session's conversation history to fit the context window without any opt-in, so a home-made trimming layer is unnecessary for that purpose.

The Messages API works differently: there, threshold compaction must be requested with a `compact_20260112` edit in `context_management.edits` and the `compact-2026-01-12` beta header. That edit belongs to Messages API requests. On Managed Agents, the developer can see compaction happening through the `agent.thread_context_compacted` event emitted for each one.